**The ticket-triage skill: purpose and structure**

Anthropic's GitHub repository anthropics/knowledge-work-plugins contains a customer-support plugin, designed primarily for Cowork (Anthropic's agentic desktop application) and also usable in Claude Code. One of its skills, ticket-triage, handles the first look at an incoming support ticket or customer issue. It categorizes the ticket, prioritizes it and routes it, and the result is a structured triage assessment that comes with a suggested initial response to the customer.

The skill's description names four situations that call for it when a new ticket arrives. The ticket may need a category. It may need a priority on the P1–P4 scale. Someone may have to decide which team should handle it. Or it may need checking, before it is routed, to see whether it duplicates another ticket or matches a known issue.

The command takes the ticket text, a customer message or a description of the issue as its argument:

```
/ticket-triage <ticket text, customer message, or issue description>
```

A customer's own words work as input, as in `/ticket-triage "I was charged twice for my subscription this month"`. A paraphrase works too, as in `/ticket-triage Customer says their dashboard has been showing a blank page since this morning`.

From there the skill sets out a workflow of six steps for Claude to follow:

1. Parse the issue.
2. Categorize and prioritize.
3. Check for duplicates and known issues.
4. Determine routing.
5. Generate the triage output.
6. Offer next steps.

The duplicate check is placed before routing, and the written assessment follows both.